ListToolsRequest/ListToolsResult and CallToolRequest/CallToolResult are the main message types developers work with in the Model Context Protocol (MCP). Both pairs are defined in the MCP specification and are exchanged once an MCP client and an MCP server are connected. The first pair concerns which tools the server provides, and the second concerns running one of those tools and returning what it produced.